**Two kinds of credential update that need the secret resent**

An update to a Bundle credential must contain the secret in two cases: when it lets the credential match more requests, and when it changes another field of `auth`. Omit the secret in either case and the request fails with `400`; adding it to `auth` (`Auth` for C# and Go users) and resending resolves the failure. The Claude Tag API, in beta for Claude Enterprise organizations, gives this refusal the error code `credential_auth_required`.